# Troubleshooting: Limit Messages and Stopped Work with Claude Usage Credits

These entries apply to Claude Pro, Max, and Ultra subscribers who have enabled usage credits, the pay-as-you-go option that takes over after a plan's included limits are fully used.

## The "approaching your limit" notice still shows

This is expected for a short time. The notification that you're approaching your usage limit can linger briefly at the switch. After your next request goes through on usage credits, it changes to "Now using credits." You have not been cut off, so keep working.

## Credits started being used with weekly allowance left

Fully using any included limit triggers the switch: a five-hour session limit if your plan has one, the weekly limit, or the Fable weekly limit on Max and Ultra plans. From that point, requests are billed at standard API rates.

## Claude stopped partway through work on credits

Usage on credits ends in two cases:

- **You reached your monthly spend limit.** This is the maximum you allow for usage credits each month. In **Settings > Usage**, "Adjust limit" sets that amount, and "Set to unlimited" removes spending restrictions.
- **Your balance ran out with auto-reload off.** Auto-reload is the web-only setting that buys credits automatically when the balance drops below your threshold. With it off, an empty balance ends usage on credits.

## Did using credits delay the reset?

No. Any session limit continues to reset every five hours, and weekly limits continue to reset once a week, as usual.